**No charts or code in an Incognito chat**

Out of habit, a sports physiologist named Rhea opens every conversation with Claude as an Incognito chat. Today she asks for a plot of sprint times, and Claude only describes what the plot would show, without using the science tools she set up.

The chat type is the obstacle. In an Incognito chat, Claude can't create files or run code. When Claude doesn't use the plugins for Claude Science, the beta available on paid Claude plans, one fix is to start a new chat that isn't Incognito, so Rhea repeats her request there.

Starting a new, non-Incognito chat is also the fix if Claude says that some of Claude Science isn't available in the chat.